**Q: We've got an audit coming and I figured a complete-looking 8D beats one with gaps. Couldn't I have the verification step drafted ahead of time?**

The reference for the root-cause-capa skill in Claude for Manufacturing warns against that. D6, "Implement and verify," is the discipline of the 8D report that needs a real-world outcome: proof that the corrective action worked. In the reference's words, "An 8D with a drafted D6 is a false record of verification, and in an audit it is much worse than an incomplete one." The skill therefore has Claude leave D6 as a structured placeholder with its fields laid out and no text filled in.